Your saved copy of a conversation may include Claude's earlier reasoning, and resending that copy unchanged is not always safe. On a model with preserved thinking, starting a new Claude API message thread (beta) with changed `system` or `tools` invalidates the existing `thinking` and `redacted_thinking` blocks. Remove them before the create request and before every later replay of the full conversation, accepting that the model will answer without that earlier reasoning. Leaving them in can produce the 400 error described as "bound to a different conversation".